An RBAC Group in the `data` array of the example 200 response for List RBAC Groups (`GET /v1/organizations/rbac_groups`, a beta Claude API endpoint for Claude Enterprise organizations only) has seven fields: `id`, `created_at`, `name`, `role_ids`, `source_type`, `type` and `updated_at`. The sample group is named `"Engineering"`, its `source_type` is `"direct"`, and its `type` is `"rbac_group"`.

```json
{
  "id": "rbac_group_012rppKaSVsmTo6NqRDXQXNF",
  "created_at": "2024-10-30T23:58:27.427722Z",
  "name": "Engineering",
  "role_ids": [
    "rbac_role_016J8xVtKpDq3Wy9ZmN2hR4s"
  ],
  "source_type": "direct",
  "type": "rbac_group",
  "updated_at": "2024-10-30T23:58:27.427722Z"
}
```